**Q: If I send Claude a message batch at 6 p.m., can I promise my manager the output by 8 p.m.?**

It will probably be ready, but the promise isn't safe. Most batches in the Message Batches API, Claude's asynchronous way of running Messages API requests, complete within 1 hour, so a 6 p.m. submission will often be finished well before 8. "Most" is not "all", though. The maximum processing time is 24 hours.

For a firm commitment, plan around the 24-hour maximum: a batch submitted at 6 p.m. could still be processing until 6 p.m. the next day. Treat 1 hour as the common case and 24 hours as the figure for deadlines and downstream scheduling.